Text written into a tool's JSON Schema is cached by the Claude API without the protections that prompts and responses get for protected health information (PHI). PHI therefore cannot appear in the name of a property, among allowed choices (`enum`), as a fixed value (`const`), or inside a regular expression (`pattern`). These four locations all sit in the `input_schema` of a tool marked `strict: true`, the setting for strict tool use.